**Q: Claude Tag tuned out of our busy Slack channel. How do I wake it up, and can our alert bot do that?**

Mention `@Claude` in the channel. When Claude has stopped reading because of message volume or inactivity, a person's mention still reaches it, and Claude reads the channel's messages again once it posts its reply.

A mention inside another app's or bot's message works the same way, except in the cases that block a bot's reply. A bot's top-level `@Claude` goes unanswered when the channel's **Respond automatically** setting is off, or when the channel is a Slack Connect channel, which is one shared with another company.